Exporting an `org:admin` access token is not enough to make a Claude Platform admin script use it. A key left over in the same shell takes priority, both in the Anthropic Python SDK and in the `ant` CLI. The client below receives no credential arguments, so the environment decides what is sent. Keep the token in `ANTHROPIC_AUTH_TOKEN` and clear the variable that would otherwise supply an Admin API key, `ANTHROPIC_API_KEY`.

```python
import anthropic

# Run with ANTHROPIC_API_KEY unset so the token is sent.
client = anthropic.Anthropic()
```